High activity on an AI tool shows that people have adopted it, and it leaves open whether the tool is working for them. For that reason, usage numbers serve as a pulse check and should not be read as proof of value. This recommendation comes from "Turning conversation into knowledge: how Slack builds human-agent teams," an Anthropic article built on a conversation with Slack Chief Product Officer Jaime DeLanghe.